How does a platform company design its architecture for model step-changes, and which of its bets succeed or fail? Vercel's approach to that question was the topic of a fireside conversation in which Guillermo Rauch, of Vercel, sat down with Anthropic's Angela Jiang. The billed agenda took in Vercel's successful bets along with its unsuccessful ones, and it also covered what turning into an "agent-pilled company" looks like from within a frontier platform team. This Code with Claude session was titled "Architecting for model step-changes."